The developer of a library-catalog assistant has no rights to change anything in her employer's Azure or AWS environments. IT handles that through tickets, and her last ticket, a screenshot of an Anthropic setup page, came back marked "not actionable".

What IT needs is the commands. When linking a cloud account in Anthropic's Verification Portal and the cloud admin is someone else, you send that person the setup commands. For AWS, click **Or use the AWS CLI** to see them. For Azure, include the directory (tenant) ID and split the work: the first command goes to someone with a Microsoft Entra role such as Cloud Application Administrator, and a subscription owner runs the second. The ticket should say to run them exactly as shown, in the account she entered, since verification checks for exactly that setup.